**It feels odd to put tool output under the `user` role when no human typed it. Is that really where a text editor edit result goes on the Claude API?**

It is. The outcome of a text editor tool edit travels as a `tool_result` block inside a `user` message, and that message follows the `assistant` message containing the `tool_use` block. Set `tool_use_id` to that block's `id`:

```json
{
  "role": "user",
  "content": [
    {
      "type": "tool_result",
      "tool_use_id": "toolu_01PqRsTuVwXyZAbCdEfGh",
      "content": "Successfully replaced text at exactly one location."
    }
  ]
}
```

The content in Anthropic's `claude-opus-5-6` example is that plain string, reporting a successful `str_replace` made with the `text_editor_20250728` tool.